# Worked example: a nightly Claude Code job on a Linux build server

A team runs Claude Code every night on Linux, authenticated with an API key:

```bash
claude -p --bare "Summarize today's failing tests"
```

They notice that old session data is piling up and that nothing appears in a scratchpad.

**Why data accumulates.** The retention sweep is Claude Code's cleanup of files older than `cleanupPeriodDays`. A `claude -p` session with `--bare` skips it, so these nightly runs never perform it. In a session without `--bare`, the sweep can still be paused if Claude Code can't safely determine the retention period, and the `retention_sweep` event explains why. An unreadable or unparsable settings file, or settings errors with `cleanupPeriodDays` or `desktopSessionCleanupPeriodDays` set, also produce a warning in `/status` that lasts until the cause is fixed.

**Why there's no scratchpad.** The scratchpad is a per-session directory for Claude's temporary files. It requires a claude.ai account sign-in, so the API key rules it out. The session must also use the Anthropic API (not Amazon Bedrock, Google Cloud's Agent Platform or Microsoft Foundry), and `enableArtifact` must not be `false`.

**Where it would be.** In a qualifying session, Claude Code creates the scratchpad inside its temp directory. On this server that is `/tmp/claude-<uid>/`, or `$TMPDIR/claude-<uid>/` if `$TMPDIR` is set. The equivalents are `/private/tmp/claude-<uid>/` on macOS and `%TEMP%\claude\` on Windows. Setting `CLAUDE_CODE_TMPDIR` relocates the temp directory. For the exact path, a person can ask Claude, and a hook script can read the `scratchpad_dir` field that it receives.